**Which fields come back when Claude moderates a message against defined categories, and how does my Python code read them?**

Anthropic's definition-based moderation example tells Claude to respond with ONLY a JSON object holding three fields. `violation` is a Boolean that says whether the message should be moderated, `categories` lists the violated categories, and `explanation` is optional and included only when there is a violation. The prompt also forbids markdown formatting and code fences. To read the verdict with the Claude Python SDK, take the first block in `response.content` whose `type` is `"text"` and pass its text to `json.loads`. Here `response` is the result of `client.messages.create`:

```python
import json

text_block = next(block for block in response.content if block.type == "text")
assessment = json.loads(text_block.text)
contains_violation = assessment["violation"]
```